**After we enabled Resumable Messages, our Claude API dashboard started counting every single response as a refusal. What changed?**

Your dashboard probably counts any response that has `stop_details`. By default that happens to work, because the Claude API fills in `stop_details` only for a refusal and leaves it `null` for every other stop reason.

Resumable Messages changes the rule. With it turned on, every response has `stop_details`, and the object's `type` repeats the value of `stop_reason`. A normal completion then has a non-null `stop_details` too, so the object's presence no longer signals a refusal.

Count responses where `stop_reason` is `"refusal"` instead. That test holds whether Resumable Messages is on or off.